**Before and after: trimming a help-desk system prompt for Claude Fable 5.2**

A help-desk chat prompt had gathered lines over several model generations. Prompts like this deserve a review during a move to Claude Fable 5.2, because Anthropic's testing showed that some instructions meant for earlier models added cost, had side effects, or no longer did anything.

```diff
 You help employees with printer, laptop and network problems.
-Answer directly without deliberating.
-One instruction per sentence, in 20 words or fewer.
```

**The first deletion.** Claude Fable 5.1 usually obeyed an instruction to skip deliberation. Claude Fable 5.2 keeps thinking at `medium` effort and above with the line in place. The working control is effort, the setting that determines how much the model thinks, so the team removes the line and lowers the level.

**The second deletion.** Claude Fable 5.2 follows style rules closely, and a hard cap on sentence length can turn its prose choppy. Early testers placed its writing above Claude Fable 5.1's and near Claude Opus 5.5's in clarity, so the team tries the prompt without the cap.

**A pair of sentences under test.** The prompt also holds two sentences carried over from Claude Opus 5.5. They tell the model to regard its previous answer as finished and to think about the new message. In Anthropic's testing at `high` effort, they cut Claude Fable 5.2's thinking on follow-up questions and made it far less likely to point out its own earlier errors. They should be left out wherever earlier answers need re-examining. Elsewhere, test first whether the model still reports its mistakes.

The new prompt ships to new conversations only, since resuming a stored conversation with a changed `system` value can fail with a 400 error.